The head guide at a walking-tour company opens an eval report for the Claude feature that drafts tour scripts. Above the table she finds `hist_acc_b` and `dur_fit`, and she has no idea what they measure. The developer offers to email a glossary.

A glossary works around a problem that the claude-api skill's full eval viewer can solve directly. The metric panel above the Eval table should read cleanly without explanation, and a cryptic metric id needs a `label`, a readable name for the metric. Here the labels could be "Historical accuracy" and "Fits the tour length". Display fixes of this kind are made in `_state.json` or in the runner's `grade` output. The developer then rebuilds by running the Node report builder on `.claude/hillclimb/<flow>/` again, and reopens `report.html` to confirm that the panel makes sense before resending it.